**Q: What sits at the top of a briefing from the litigation-legal `matter-briefing` skill?**

The template in Anthropic's claude-for-legal repository opens with a work-product header, which differs by role according to the plugin config. After the title come six fields:

```markdown
**Status:** [status / stage]
**Risk:** [rating] ([severity] × [likelihood])
**Materiality:** [category]
**Outside counsel:** [firm — lead]
**Last updated:** [date] [flag ⚠️ STALE if >30d]
**Conflicts:** [status — flag ⚠️ if `pending` or `not-run`]
```

The risk rating is shown with its two components, severity and likelihood. The conflicts status, which reports the state of the matter's conflicts check, gets a warning flag when it is `pending` or `not-run`.